**One text block, but `end_block_index` is 1?**

*My search result has a single block of text. Claude's citation shows start 0, end 1. There is no block 1. Off-by-one error?*

The end is exclusive, so those numbers are correct. In a `search_result_location` citation from the Messages API, `start_block_index` is the 0-based position of the first cited block in the `search_result` block's `content` array. `end_block_index` marks where the range stops without being included, and it is always greater than the start.

A search result with one text block is therefore cited as:

```json
"start_block_index": 0,
"end_block_index": 1
```

The pair works as a slice, `content[start_block_index:end_block_index]`. Citing only the second block of a three-block result gives 1 and 2.